An agricultural supplier classifies soil reports overnight in bulk and estimates the size of each request beforehand. After moving to Claude Fable 5.1, the size estimate failed first. The developer skipped it and submitted the bulk job, which hit the same rejection:

```
tool_choice: type "tool" and "any" are not supported for this model.
```

This 400 comes from the Claude API when a request forces tool use, with `tool_choice` set to `{"type": "any"}` or `{"type": "tool", "name": "..."}`, on a model that rejects it. Those models are Claude Fable 5.2, Mythos 5.2, Fable 5.1, Mythos 5.1, Opus 5.6, Opus 5.5, Sonnet 5.6 and Sonnet 5.5. The rejection also applies on `count_tokens` and Batches, which explains both failures.

All three paths need the same change: send `{"type": "auto"}`, state the expected tool in the prompt, check that a call was made, and retry if it wasn't.